Users browsing a carousel of product picks or search results can see why each item is there if Claude's reasoning travels with the item and appears on its card. The widget shows that reasoning as a small callout within the card. In the widget-templates reference of `build-mcp-app`, a skill of the mcp-server-dev plugin in anthropics/claude-plugins-official, this pattern is headed "Put Claude's reasoning in each item", is listed among those that tested well, and uses a per-item field named `note`.